**Stopping malformed call-handling payloads before they reach Zoom Phone**

A badly formed call-handling payload should be rejected before the API call goes out to Zoom Phone. That is the advice of `call-handling-patterns.md`, a reference in the phone skill of the partner-built Zoom Plugin for Claude, and it places the check on the server. Its wording is: "Keep a server-side validator to reject malformed call-handling payloads before API call."